**What request rate fills a Claude apps gateway replica?**

*I know the limit is 256 simultaneous upstream requests by default, but my dashboards show requests per second. How do I convert one into the other?*

Divide the limit by the average number of seconds a request stays open. The result is roughly the request rate at which one Claude apps gateway replica uses up all of its upstream slots.

Take an average of 10 seconds per request. At the default limit, 256 divided by 10 gives about 26 requests a second, and that rate fills the replica. Longer-lived requests lower the figure and shorter ones raise it. For streaming responses, measure the open time through to the end of the stream, since the slot is held until then.